Last quarter a logistics company's tracking feature slowed down at peak hours because a shipping vendor started refusing requests. Its backend engineer is about to connect a second vendor and wants to know beforehand how many calls he is allowed to make.

Anthropic's guide "How to integrate APIs seamlessly" (October 27, 2025) advises analyzing the API documentation upfront. Doing so helps identify three things before deployment. The first is the rate limit threshold, the point at which the vendor starts throttling. The second is the counting method, which may be per user, per IP or per API key. The third is the reset window, after which the count starts again.

The counting method needs checking because each vendor implements rate limiting differently. With these details known early, the engineer avoids the trial-and-error cycle of discovering rate limits through production failures.